**Q: I made a nice AI-generated illustration for my MCP proposal. I assumed the AI rules only cover text and code, so can I attach it?**

That assumption is mistaken. The Model Context Protocol (MCP) project prohibits posting AI-generated multimedia, and the category includes images, audio and videos without being limited to them. The project's position is simply that it is not the right place for such material. Disclosure makes no difference here, since the rule applies whether or not you say that AI produced the illustration. Posting it can result in a ban from the `modelcontextprotocol` organization and its community spaces, up to and including a permanent ban. Leave the AI-generated image out of your proposal.